**My understanding is that the "Verified" label on GA4 Skills by Automations.app is about who the developer is. Have I got that right?**

Yes. In the Claude marketplace, Verified is a developer tier, and Verified plugins come from developers whose identity Anthropic has verified. GA4 Skills by Automations.app carries that tier, with Automations.app named as its maker. The label is not a Google endorsement: the listing says the plugin's Google Analytics 4 (GA4) skills were not created or endorsed by Google. For anyone browsing by category, the marketplace files GA4 Skills by Automations.app under Data and Websites.